Saving an agent that names the MCP server can fail on a self-hosted Claude Managed Agents deployment as long as the operator hasn't set up their server. Keycloak setup therefore begins with the agents and subagents that exist already, each getting a user based on the ID and scopes from the operator. Once the operator's server is set up, every new agent or subagent goes through the same **Add an agent** steps.